**If I ask @Claude in channel A to post something in channel B, whose permissions apply?**

Channel A's. When you ask Claude Tag in one Slack channel to post into another, Claude works with the access and instructions of the channel where you asked, not those of the target channel. A credential that applies only to channel B therefore isn't available for that request. Private channels are closed in both directions: from a private channel Claude doesn't post anywhere else, and nothing asked elsewhere makes Claude post into a private channel. If either A or B is private, the cross-post won't happen.